# Code review: a Python port from OpenAI to Claude Opus 5.6

This change points an official OpenAI SDK client at Claude through Anthropic's OpenAI SDK compatibility layer.

```python
import os

from openai import OpenAI

client = OpenAI(
    api_key=os.environ.get("ANTHROPIC_API_KEY"),
    base_url="https://api.anthropic.com/v1/",
)

response = client.chat.completions.create(
    model="claude-opus-5-6",
    temperature=0.2,
    messages=[
        {"role": "system", "content": "You are a helpful assistant."},
        {"role": "user", "content": "Who are you?"},
        {"role": "system", "content": "Answer in one sentence."},
    ],
)

print(response.choices[0].message.content)
```

**Approved: client setup.** The base URL targets the Claude API, the model name is a Claude model, and the environment variable should hold a Developer API key from the Claude Console. Reading `response.choices[0].message.content` is the right way to get the text.

**Blocking: `temperature=0.2`.** Claude Opus 5.6 falls under the rule for Claude 4.7 and later models and Claude Mythos Preview, where a `temperature` under 1 returns a 400 error. A `top_p` that differs from `0.99` does too. Delete the line, and don't add `top_p` as a substitute.

Leaving both out has a second benefit. Depending on the model, output from a request with a non-default `temperature` or `top_p` might lack the text watermark, so anyone relying on the watermark should send neither.

**Comment: the second system message.** It won't stay after the user turn. The layer hoists every system or developer message, whatever its position, and concatenates them into the top-level `system` field. If placement matters, use mid-conversation system messages in the native Claude API.